`SHELL_OPERATORS` is the set of operators that Anthropic's example Python validator for the Claude API bash tool refuses in commands Claude requests:

```python
SHELL_OPERATORS = {"&&", "||", "|", ";", "&", ">", "<", ">>"}

for token in tokens[1:]:
    if token in SHELL_OPERATORS or token.startswith(("$", "`")):
        return False, f"Shell operator '{token}' is not allowed"
```

Here `tokens` comes from `shlex.split(command)`. An operator is caught only when it stands as its own word. Any token after the first that starts with `$` or a backtick is refused too. An operator glued to a word escapes: in `cat data.txt|grep x`, `data.txt|grep` stays one token.